A team lead notices that one analyst's request for more spending room shows as approved although nobody on the admin team touched it. Praveen Chinwe checks the spend limit increase request in the Claude API and finds a `resolution` of type `auto_approval`. That means the request was approved under the organization's auto-approval setting, which raised the member's per-user limit for the request's `period` by a fixed amount for the rest of that period.

The resolution holds the numbers he needs: `amount` is the limit the approval set, `increase_amount` is what was added to the limit that stopped the member, and `currency` is the ISO 4217 code for both. Both amounts are non-negative integer strings in minor units, so `"50000"` in USD is $500.00.